**Q: I've read the `/gaps` skill file in the regulatory-legal plugin and it's only four steps. Surely that's everything Claude needs to manage the tracker?**

It isn't. The `/gaps` skill in the Regulatory Counsel plugin, part of Anthropic's claude-for-legal repository, tells Claude to load a reference skill named gap-surfacer before doing substantive work, because the detail lives there. Gap-surfacer holds the detailed tracker schema, the status-report format, the reminder cadence, and the close and risk-accept modes. It also holds the owner-notification logic, which `/gaps` summarizes as "per-send confirmation, no exceptions", and the consequential-action gate. The plugin's README describes such gating: consequential actions such as filing, sending and executing are gated behind explicit confirmation. The four steps in `/gaps` only cover reading the tracker and choosing among closing, risk-accepting and reporting.